**Applying Trusted organizations for sandboxes**

**Trusted organizations for sandboxes**, when your plan's **Capabilities** page shows it, lets a specific Claude Console organization's keys work in Claude Code cloud sessions. List only organizations you trust, since malicious sandbox code could send them data.

1. Add your Console organization to the list.
2. If **Allow API keys and sign-ins from any organization** is on, turn it off and wait about 15 minutes. Sessions that start or resume sooner can keep using unlisted organizations' keys until they stop.
3. Start a new session to apply the list.